**As our Entra admin, do I have to approve it when someone links a personal Outlook.com account to Claude, and will our Conditional Access rules cover it?**

No on both counts. Personal accounts, which people can connect to the Microsoft 365 connector on Free, Pro, Max, and Ultra plans, use their own separate Microsoft applications that accept only personal accounts. Your tenant's applications and its consent play no part. Each person consents for their own account, with no admin step. Microsoft Entra controls such as Conditional Access and app assignment don't apply to these connections. On Team and Enterprise plans, the personal account option isn't shown at all.